**The `/enable` route for API keys is a sensitive action. Can I get around that by updating the key's status field?**

No. The Admin API has two ways to enable an API key in a Claude Console organization, and both are sensitive actions, meaning requests that can change access, weaken protections, or move data. One is the dedicated route:

```
POST /v1/organizations/api_keys/{api_key_id}/enable
```

The other is `POST /v1/organizations/api_keys/{api_key_id}` with this in the body:

```json
{"status": "active"}
```

Either form changes who has access, so switching from one to the other doesn't change which credential you need. Authenticate with an access token that has the `org:admin` scope whichever route you choose.